**Resuming a subagent in the Claude Agent SDK**

Resuming is the Claude Agent SDK feature that lets a subagent, a separate agent instance spawned by the main agent, continue from where it stopped instead of beginning again. The resumed subagent keeps its full conversation history: every earlier tool call, every result, and its reasoning. Because that history is intact, it can answer follow-up questions that depend on what it learned during its first analysis.